The invention-intake skill, part of the ip-legal plugin in Anthropic's claude-for-legal repository, screens invention disclosures using company-specific context from a practice profile, a CLAUDE.md file written by the plugin's cold-start interview. It takes four items from that profile. The first is the company's patent filing strategy. The second is its technology areas of interest, meaning where it files and where it does not. The third is its filing budget posture. The fourth is the approval chain: who signs off on a filing decision, and who receives the invention if it passes the screen.